**Tools for checking and parsing a plugin settings file**

Checking that a Claude Code plugin's `.local.md` settings file is structured correctly is the job of `validate-settings.sh`. Pulling individual fields out of the file's YAML frontmatter is handled by `parse-frontmatter.sh`. Both are development tools, and they are the two utility scripts in the `scripts/` directory of the plugin-settings skill, which the plugin-dev toolkit in anthropics/claude-plugins-official includes.